**Where do `clear_at` and `output_config` go on a beta Claude message?**

Putting either field on a user or assistant turn does not fit the types in version 2 of the Anthropic Python SDK or version 1 of the TypeScript SDK, the releases that use Claude API version `2026-10-21`. Both fields are defined only for the system role in beta, and a message of that role may also omit `content`. The type that holds them is `BetaSystemMessageParam`.